**On k3s, is it `cni0` or `cni0+`?**

*Adapting the echo-request drop rules for self-hosted Claude Managed Agents sandboxes. `ip link` shows `master cni0` on my pod interfaces. What goes after `-i`?*

Write `cni0`, with no plus sign. When the pods' interfaces have a `master`, its name takes the place of the whole `veth+`:

```bash
iptables -w -t mangle -I PREROUTING 1 -i cni0 -p icmp --icmp-type echo-request -j DROP
ip6tables -w -t mangle -I PREROUTING 1 -i cni0 -p ipv6-icmp --icmpv6-type echo-request -j DROP
```

Without a `master`, you would keep the `+` and swap only `veth` for the prefix that `ip link` shows. Run both rules on each sandbox node and at every boot, then repeat the ping test.